DataHub's MCP server, available through the DataHub plugin in the Claude marketplace, surfaces curated knowledge to AI agents. Its listing names four kinds: runbooks, FAQs, business definitions and vocabularies. The stated purpose, in DataHub's listing, is that agents then operate with the same shared understanding as the organization's own teams.